**Limiting and auditing what shell commands can send off a machine (Claude Code)**

A shell command that Claude Code runs, in Bash or in PowerShell, can move session content off the computer. An administrator who wants a record of those commands collects the `tool_decision` and `tool_result` events through OpenTelemetry. To restrict the commands, the administrator works with the `sandbox` keys in managed settings. Three of them sit directly under `sandbox`: `sandbox.enabled`, `sandbox.failIfUnavailable` and `sandbox.allowUnsandboxedCommands`. The other two sit under `sandbox.network`: `sandbox.network.allowedDomains` and `sandbox.network.allowManagedDomainsOnly`.